**An approval request from a helper working on the side**

While Tomás edits a React component with Claude Code, a permission request appears for a command he did not just ask for. He does not want that command to run, but he worries that refusing will kill the dependency audit he started earlier.

The request comes from a background subagent, a helper assistant that Claude Code runs concurrently with the main conversation. When a background subagent reaches a tool call that needs permission, Claude Code shows the prompt in the main session and names the subagent that is asking, so Tomás can see which helper wants it. Approving lets the subagent continue. Pressing Esc denies that single tool call without stopping the subagent, so he can refuse the command without ending the audit.